Copying is a recurring chore when a Claude Enterprise MCP tunnel stack spans several Docker Compose hosts. Whenever a new server certificate is signed, you carry it over to each host that was added to the deployment, since those hosts have no renewal of their own. With a setup token or your own CA (certificate authority), renewal follows the daily schedule from setup and happens in exactly one place, the first host.